At a crop-irrigation startup, a Java service launches an assistant run each time a field controller's firmware repository changes, and the engineer on call has no quick way to look at what a given run did. The log holds only timestamps.

Claude Managed Agents, which the Java SDK exposes under `client.beta()`, gives every session a trace page on platform.claude.com. The address is a fixed prefix followed by the value of `session.id()`, so the service can print a clickable link as soon as the session exists:

```java
System.out.println("Trace: https://platform.claude.com/workspaces/default/agents/sessions/" + session.id());
```

One part of that URL depends on the account setup. The segment `default` is correct only when the API key belongs to the Default workspace. If the irrigation team's key lives in any other workspace, that workspace's ID replaces `default` in the path.